`s3:if-none-match` is the condition key that distinguishes the two write grants on the review role for a customer-held Amazon S3 bucket in Claude Platform's Enterprise Frontier Safeguards (EFS). Writes to `review-summaries/*` and `review-notices/*` must carry `If-None-Match`, and writes to `review-cases/*` face no such condition. All three prefixes require SSE-KMS with the CloudFormation stack's key, `RetentionKey`, named by ARN. The summaries and notices grant includes these conditions:

```yaml
StringEquals:
  s3:x-amz-server-side-encryption: aws:kms
  s3:x-amz-server-side-encryption-aws-kms-key-id: {"Fn::GetAtt": [RetentionKey, Arn]}
"Null":
  s3:if-none-match: "false"
```